Marco writes release announcements for a small mobile game and asks Claude Code to draft them. To get a heart or another symbol into his prompt, he keeps a browser tab open and copies from it.

Claude Code's prompt input has emoji shortcodes, which make the extra tab unnecessary. A shortcode is an emoji's name typed after a colon. If Marco types the complete form `:heart:`, Claude Code swaps it for ❤️ the moment he enters the closing `:`. When he remembers only part of a name, a `:` plus two or more characters, such as `:hea`, brings up a suggestion popup, and `Tab` or `Enter` inserts the highlighted emoji.

Position matters: the shortcode has to begin the input or come after a space. A colon in the middle of a word or a URL opens no suggestions.